**Policy compiler: order of options per clause**

The policy compiler in the Claude Cookbook guide "Content policy enforcement with Claude" is the stage where Claude turns policy clauses into rules. It tries three options in order. First comes an operator on an existing schema field. Second is a derived judged field, a yes/no question that a model answers at extraction. Last is `uncompilable`, meant for clauses that need external data, such as a lookup in a gaming-license registry.